Weeks rather than years is the time Anthropic claims it takes for Claude's capabilities to reach a government mission. It ties the claim to the starting point: an agency works from an assessed package and not from zero, because the environment is already FedRAMP High authorized. The product delivered this way is Claude for Government. Amazon Bedrock and Google Cloud Vertex AI are two further channels through which government can access Claude.